To connect your web server to the example Python handler that triggers self-hosted Claude Managed Agents workers (beta), supply two inputs and expect two outputs. Pass in the request body as raw bytes, together with the headers as a dictionary of strings. Back comes a tuple: a dictionary of strings for the response body, followed by an integer HTTP status, such as `{"status": "ok"}, 200` or `{"status": "shutting down"}, 503`. The coroutine that offers this interface is named `handle`:

```python
async def handle(raw: bytes, headers: dict[str, str]) -> tuple[dict[str, str], int]:
```